# Worked example: giving Claude Tag an AWS role

A platform team wants Claude Tag to call AWS APIs from its operations channel in Slack, under permissions the team controls with IAM. The fitting choice in Federated agent access is the **AWS role** connection type.

**Trust.** AWS accepts Anthropic's identity token through an IAM OIDC identity provider. The team's IAM administrator writes a trust policy for the role that names Anthropic's issuer and the team's organization.

**Why the organization must be named.** A first draft of the policy checked only issuer and audience. That draft was unsafe, because every Claude Tag organization's tokens share one issuer and every organization's AWS tokens share one audience. A stranger's token could be correctly signed, unexpired and addressed to AWS. The token's subject is what names the organization, which is why each connection type requires a subject check. The administrator adds one.

**Checking the policy.** An admin opens the **Cloud roles** table, selects **Check trust policy** in the role's row, and pastes the revised policy. The tool compares it with that connection's token format. It runs in the browser and leaves the connection unchanged.

**At request time.** When Claude needs AWS, the identity token is exchanged for temporary credentials for the role. Agent Proxy, which forwards requests from Claude's sandbox, signs the request with those credentials. For the other connection types it attaches the result to the request instead.

**Ending access.** Months later the project closes and an admin removes the connection in the console. Claude stops using the role within about a minute. AWS credentials exchanged before the removal last 1 hour, the role session length, and an identity token already issued lasts 10 minutes from its issue.